**Five mistaken readings of EFS evidence, corrected**

Organizations running Enterprise Frontier Safeguards (EFS), a beta capability of Claude Platform, inspect their own bucket and logs. The bucket holds Sealed Safety Data (encrypted prompts, responses and model reasoning), and the optional customer-managed key encrypts the workspace's data. The beliefs below lead to wrong conclusions.

**"Objects are landing under `slab/`, so my new workspace is live on this bucket."**
That inference fails when a different workspace already sends data to the bucket. New objects under `slab/` or `safeguards-data/slab/` then say nothing about your change. Ask your Anthropic account team before real traffic goes in.

**"Key calls should equal API requests."**
They don't line up. Once the key is in effect, its audit log records calls from Anthropic, though not one for each request.

**"Anthropic appears under a single AWS account ID."**
Two different values are involved. For an Amazon S3 bucket, each `AssumeRole` call into the IAM roles that your setup created should come from the account your setup file named, which is `804820989669` in files from the Claude Console. For the key, AWS CloudTrail shows `userIdentity.accountId` `915198916910`.

**"The account ID is the whole identity for key calls."**
The `userIdentity.principalId` matters too: it ends in `:anthropic-cmek`. Any call that isn't from your team should come from the identity named on the setup page for your key's service.

**"An unknown caller is purely an internal matter."**
Your own logs are where you see who reaches the S3 bucket and the key, and finding another caller there is a reason to contact your Anthropic account team.